**`Access token is expired` (Zoom REST API error)**

`Access token is expired` is a Zoom error message listed under "Token Expiry / Scopes" in `common-issues.md`, the REST API troubleshooting guide of the Zoom plugin for Claude. The guide gives two remedies: refresh the token, or request a new S2S (server-to-server) token. An access token is the credential an app sends with its API calls. The plugin is kept at `partner-built/zoom-plugin` in Anthropic's knowledge-work-plugins repository on GitHub.